**Request more usage** is the claude.ai control that a Claude Enterprise member clicks to create a spend limit increase request. The Spend Limits API cannot create these requests. Each one has a `status` of `pending`, `approved` or `denied`. A `pending` request is awaiting admin action, and the other two statuses are terminal, so a request that reaches either one stays there. A member never has more than one `pending` request at a time.